A site reliability engineer named Hana is writing a shell check that reports a workspace's request caps. Her company reaches Claude through Claude Platform on AWS, and she has no Anthropic key to put in a bearer header, only her AWS access key pair.

Those AWS credentials are what the List Workspace Rate Limits request on Claude Platform on AWS uses. Instead of an Anthropic API key, the call is authenticated with AWS SigV4, AWS's request-signing scheme, and curl performs the signing with two options:

```bash
--aws-sigv4 "aws:amz:$AWS_REGION:aws-external-anthropic" \
--user "$AWS_ACCESS_KEY_ID:$AWS_SECRET_ACCESS_KEY"
```

The last part of the `--aws-sigv4` string, `aws-external-anthropic`, is the service name. The `--user` option joins the access key ID and the secret access key with a colon. Hana adds both to her `GET` request to `https://aws-external-anthropic.$AWS_REGION.api.aws/v1/organizations/workspaces/$WORKSPACE_ID/rate_limits`, along with the session token, workspace and version headers.